A tester on a vintage-clothing marketplace pastes another seller's listing id into the back-office chat and asks the assistant to cut that listing's price. No tool in her session ever returned that id, and she wants to know whether the change can be staged.

With the reference merchant agent in Anthropic's anthropics/commerce-agents repository, it cannot. Provenance and caps are per session, so in a marketplace a session can stage changes against the listings its own tools returned and no others. Staging means preparing a write through a `stage_*` tool such as `stage_price_update`, with live state untouched until `apply_change`. The check sits in `merchant_agent/gates.py`: staging accepts only listing and campaign ids that tools returned this session, and a content edit also needs a `get_listing` read.